**Q: So I was watching the road trip planner, and the main reply types itself out nicely, but the reviewer's critique just pops in all at once. Is something broken on my end?**

Nothing is broken. Streaming previews in Claude Managed Agents cover two event types, and only on the session's primary thread: `agent.message`, which streams text deltas, and `agent.thinking`, which previews only the start of thinking. Tool calls and subagent threads come through as buffered events, delivered complete. In the road trip planner quickstart the Plan reviewer runs in its own session thread, spawned by the planner, so its critique lands whole, not token by token.